The earnings-analysis skill in Anthropic's anthropics/financial-services repository marks citations as mandatory. Every figure and table in an earnings update must cite specific sources with clickable hyperlinks. In Word, document names appear as blue, underlined links that the reader can Ctrl+Click to open, and plain text URLs are not acceptable. The skill's template for a citation looks like this:

```
Source: Q3 2024 10-Q filed November 8, 2024; Company earnings release
        [Hyperlink "10-Q" to: https://www.sec.gov/cgi-bin/viewer?accession=...]
        [Hyperlink "earnings release" to: https://investor.company.com/news/q3-2024]
```